# Glossary: effort and thinking terms for Claude Sonnet 5.5

**Effort.** The main Claude API control over how much Claude Sonnet 5.5 thinks, which in turn affects quality, latency, and cost.

**Initiative.** How far Claude Sonnet 5.5 proceeds without being told. It varies with the effort level and with the request. Lower effort sometimes produces a check-in before a coding task is complete, while higher effort or an open-ended request can produce more work than was asked for. The effort level and system prompt instructions are the two means of adjusting it.

**`between_tools`.** The thinking setting, sent as `thinking: {"type": "between_tools"}`, that runs Claude Sonnet 5.5 without up-front thinking. It is accepted at `high` effort or below.

**`xhigh` and `max`.** Effort levels at which Claude Sonnet 5.5's thinking and replies become much longer. They do not accept `between_tools`, so up-front thinking cannot be switched off there. Keep them for work where your measurements show a quality gain.

**Self-started review.** Extra rounds of checking and verification that Claude Sonnet 5.5 can begin after finishing a task at `xhigh` or `max`, sometimes using subagents when the harness supplies them. The model may also fix related problems it spotted on the way. The behavior takes more time and tokens and is rare at `high` or below, where routine work belongs.

**Per-message effort change.** A beta mechanism for switching effort in the middle of a conversation while the prompt cache survives. Editing the top-level `effort` value between requests invalidates the cache. A per-message change applies to all following turns until a later one overrides it, and it depends on adaptive thinking. Combined with `between_tools`, it produces a 400 error.